Three economics undergraduates share one presentation slot and don't know how much detail their request to Claude should carry. They can adapt the example prompt in Claude Academy's "Turn research into presentations" use case for Claude.ai.

That prompt concerns a group paper on sleep quality and academic performance. It states that 4 presenters share 12 minutes before a mixed audience of professors and students. It asks Claude to extract the 3-4 most compelling findings, create a narrative that builds from problem to insights to implications, and design visual slides that simplify complex data without losing accuracy. Finally it names two deliverables: a Canva slide deck outline with clean visuals, data charts and transitions, and a speaker notes document. The students swap in their own topic, timing, audience and head count, and connect the Canva connector so that Claude can generate the deck.